A product manager named Olu and two engineers have spent twenty messages in a team thread narrowing down a broken date picker. The usual next move is for someone to leave the conversation, open a terminal, and retype the whole problem for Claude Code. Olu would prefer to start the work where the discussion is happening.

Claude Tag is built for that. Mentioning `@Claude` in a channel or thread spawns a cloud session, which makes it the right choice for starting tasks directly from a team conversation. Olu writes the request in the thread and includes the `@Claude` mention.

The work happens in that new cloud session, not in an engineer's open terminal. Claude Tag is also distinct from the Claude Code feature called channels, a research preview that pushes messages from non-Claude sources into a local session that is already running.